**`Auto mode is unavailable` stop message in Claude Code**

This message is how Claude Code's auto mode, the permission mode in which a classifier checks actions, stops a turn after repeated responses with no safety verdict from the server:

```text
Auto mode is unavailable — the server returned no safety verdict for the last 10 responses, so Claude stopped. Send a message to try again, or switch out of auto mode.
```

Send another message and Claude tries again, with the count of responses starting over. Versions before v2.1.280 never stopped the turn this way.